The date in the banner of the claude-for-manufacturing plugin's Quality Register comes from the rows themselves: it is the earliest moment at which any row was first written. Each row, one per NCR (nonconformance report), holds that moment as a timestamp with zone. The `ncr-writeup` skill sets it, and later writes to the same row preserve the original value. The quality register record contract names this required field `first_recorded_at`, and the banner uses the oldest one among the rows.